Suppose an agent worked through several turns of a debugging task on Claude Opus 4.8 with thinking turned on, and the team changes the model ID partway through. Does the reasoning behind those turns survive? It does when the new ID is `claude-fable-5-2`. Claude Fable 5.2 reads the Claude Opus 4.8 thinking blocks in the Messages API history, so the conversation continues with that reasoning available.